A founder of a mid-sized company wants every employee to try AI seriously, but regular deadlines keep crowding it out. He asks whether anyone has simply stopped normal work to make room. Zapier did so in March 2023 with what it called a "Code Red" strategy. According to Anthropic's Claude Enterprise case study on Zapier, the company paused normal business operations and ran a company-wide AI hackathon. Its 360-person team produced 150 ideas and more than 60 submissions. The case study presents this event as part of Zapier's commitment to AI adoption and the start of a cultural shift that let teams move faster and work more strategically.